A subtitle-editing tool uses more than one Claude model, some traffic at the regular pace and some at the quicker one. Its developer wants a grid with every model-and-pace combination and has been making a separate call per cell.

Repeating `group_by[]` produces the grid in one call. On `/v1/organizations/usage_report/messages`, the usage endpoint of the legacy Usage and Cost API for Claude Console organizations, the parameter may be given more than once, with values such as `model`, `inference_geo`, and `speed` (standard versus fast mode). For this grid the query includes:

```text
group_by[]=speed&group_by[]=model
```

Every dimension that can be filtered can also be grouped on: API key, workspace, model, service tier, context window, data residency, and speed. For a new integration, the beta Usage and Cost Analytics API offers more grouping and filtering dimensions.